# How to add a direct resource with the MCP Python SDK and test it

This guide adds a read-only list of document IDs to a Model Context Protocol (MCP) server written in Python. A resource is data that the server exposes at a URI, and a direct resource is one whose URI has no parameters. The code assumes that `mcp_server.py` already defines the server object `mcp` and a dictionary named `docs` keyed by document ID.

**1. Decorate a function.** The `@mcp.resource()` decorator takes the resource URI and a `mime_type` argument. The same decorator also creates templated resources, whose URIs contain parameters.

```python
@mcp.resource(
    "docs://documents",
    mime_type="application/json"
)
def list_docs() -> list[str]:
    return list(docs.keys())
```

**2. Return plain Python data.** The function returns a list of strings even though the `mime_type` is `application/json`. The MCP Python SDK serializes the return value automatically, so no manual conversion to a JSON string is needed.

**3. Start the MCP Inspector.** The Inspector is a tool with a web interface for testing a server. Launch the server with this command, then open the web interface:

```
uv run mcp dev mcp_server.py
```

**4. Find and run the resource.** The Inspector separates the two resource types. Since `docs://documents` is direct, it appears in the main "Resources" section, while any templated resources are listed under "Resource Templates". Click the resource to test it. The Inspector displays the exact response structure that the server returns, which here contains the list of document IDs.